**Reviewing a design from Claude before it goes out**

*The graphic Claude made looks great and it used our approved files. Can I just export it?*

Check it first, because a posted graphic is hard to correct. Review the design before you export, use or share it, in this order:

1. Compare each quote, number and line with the file it came from, word for word.
2. Read Claude's list of its own wording, then get those words approved or replace them.

Asking Claude to cite its sources and state its assumptions makes both steps possible. If you find a problem, such as a headline that isn't an approved line, tell Claude in the same chat where the design was made and ask it to correct the design.